Before a strategy meeting, a corporate development associate wants to know which ratios he can expect on a target profile beyond the raw revenue and debt figures.

The tear-sheet skill in the S&P Global plugin (anthropics/financial-services repository) lists five groups of derived metrics for Claude to compute:

- **Margins:** Gross Margin %, EBITDA Margin %, FCF (free cash flow) Margin % and Operating Margin %.
- **Growth rates:** year-over-year (YoY) revenue growth, segment revenue growth and EPS growth.
- **Efficiency ratios:** FCF Conversion, defined as FCF/EBITDA, plus R&D as % of Revenue and Capex as % of Revenue.
- **Capital structure:** Net Debt, defined as Total Debt − Cash & Equivalents, and Net Debt / EBITDA.
- **Segment mix:** each segment's revenue as a % of consolidated total revenue.

All of these are computed in Step 3b, after data collection has finished.